To move quickly through the Electron Meeting SDK documentation by feature area, a reader of the partner-built Zoom plugin for Claude is directed to one companion file. The Electron API Reference (`electron-reference.md`), part of the plugin's Meeting SDK skill in the anthropics/knowledge-work-plugins repository, names broad areas such as settings controllers and auth and SDK bootstrap, then links onward for navigation. That linked file is the Module Map, `module-map.md`.